**When SDK-based compaction fires by default**

At 100,000 tokens, an Anthropic Python SDK tool runner with compaction enabled reaches its default trigger for summarizing the conversation and resuming from that summary. The following argument to `client.beta.messages.tool_runner` (SDK 0.74.1 or later) relies on that default:

```python
compaction_control={"enabled": True}
```

To make compaction start at a different token count, add the optional `context_token_threshold` field to the same dictionary. The default value is documented in the November 24, 2025 Claude Cookbook compaction tutorial, which steers Opus 4.6 workloads toward server-side compaction and away from SDK-level configuration.